**Q: I run a one-person shop. Is it true that Shopify's machine learning head has compared Sidekick to having a co-founder?**

Yes. In Anthropic's case study on Shopify, Andrew McNamara, the company's Vice-President & Head of Machine Learning, described Sidekick as "a co-founder" that merchants can lean on. Sidekick is Shopify's AI commerce assistant, built with Claude on Google Cloud. The description was tied to businesses like yours: Sidekick is called particularly valuable for small shops just getting into commerce, which typically have only one employee. McNamara also passed along what many merchants had told Shopify, namely that Sidekick "feels like a lifeline for small businesses" and helps them "come out on top."